Getting a tool executed in the Model Context Protocol (MCP) takes one instruction and one reply. The MCP client tells the MCP server, in effect, "run this specific tool with these arguments," and the server sends back whatever the execution produced. The instruction going from client to server is the CallToolRequest, and the message that brings the results back to the client is the CallToolResult.